# Style Guide Entry: The `name` Field of an Agent Skill

**Scope.** This entry applies to `name`, a field in the YAML frontmatter of `SKILL.md`, the file that defines an Agent Skill on Claude Platform.

**Permitted characters.** Only lowercase letters, numbers and hyphens may appear. Capitals, spaces and underscores are therefore out.

**Reserved words.** A name cannot contain `anthropic` or `claude`, which rules out `anthropic-helper` and `claude-tools`.

**Form to consider first.** Anthropic suggests considering the gerund, a verb plus -ing, because it makes plain which activity or capability the Skill offers:

- `processing-pdfs`
- `analyzing-spreadsheets`
- `managing-databases`
- `testing-code`
- `writing-documentation`

**Other accepted forms.** The gerund is a suggestion, and two alternatives are acceptable:

| Form | PDF Skill | Spreadsheet Skill | Status |
|---|---|---|---|
| Gerund | `processing-pdfs` | `analyzing-spreadsheets` | Suggested |
| Noun phrase | `pdf-processing` | `spreadsheet-analysis` | Acceptable |
| Action-oriented | `process-pdfs` | `analyze-spreadsheets` | Acceptable |

**Consistency.** Pick one row of that table and stay in it. A single pattern pays off in four ways. Skills become easier to refer to in documentation and in conversation. A reader can work out a Skill's purpose from the name. Organizing and searching several Skills gets simpler. The library as a whole remains professional and cohesive.

**Example frontmatter line.**

```yaml
name: managing-databases
```

This value uses allowed characters only, contains neither reserved word, and matches a collection whose other Skills also use gerunds.